**Q: Which parts of the eval runner do I write myself when using the Claude API skill, and does that change if one of our services already has a runner?**

For a project with no runner, copy `shared/evals/report/runner-scaffold.mjs` from the Claude API skill into the repo and fill in three functions: `loadCases`, `runCase` and `gradeCase`. They match the three parts of an eval, which are the input examples, a way to run the app on each input, and a way to grade each output.

The service that already has a runner keeps it. Before the hillclimb loop (the rounds of changing and re-measuring the app) starts, check that this runner has the scaffold's properties, such as rep-aware filenames with resume, jittered backoff, a per-case wall-clock ceiling, a failure sidecar and the harness-integrity gate.